# Interface specification: status area for a research assistant on Claude Sonnet 5.6

The assistant streams responses from Claude Sonnet 5.6 through the Claude API. On this model, as on Claude Opus 5.6, a thinking block's summary arrives only after the reasoning in that block ends, so the status area can't rely on summary text while Claude thinks.

**Activity line.** To tell the user what Claude is working on, the app requests thinking titles with `display: "titles"`. Titles take the place of summaries. Every `thinking_delta` event (the streamed piece of a thinking block) that has text carries one title, and the activity line shows the latest.

**Effort indicator.** To tell the user how much Claude has thought, the app streams the estimated token count, which is in beta and needs the `thinking-token-count-2026-05-13` beta header. The label reads "about" before the number, because the `estimated_tokens` values are approximate.

**Cost footer.** The footer reads billed tokens from the response's `usage`. It must not reuse the number from the effort indicator.

**Answer pane.** Render text as it arrives. On Claude Sonnet 5.6 the wait applies to the summary, while the rest of the response, progress updates included, streams as usual. No extra buffering is needed.

**Summary mode.** Users who prefer a summary to titles get `display: "summarized"`. The `thinking` field can be empty even when the response finishes normally, so the panel hides itself in that case and shows no error.

**Conversation history.** What the interface hides doesn't change what the app stores. A thinking block with an empty `thinking` field and a `signature` (the encrypted full thinking) goes back to the API as usual, inside the unchanged assistant `content`.